**Blocking sandboxed writes to a file in the working directory**

To stop sandboxed writes to a file that sits in the session's working directory, a TypeScript Agent SDK application has to name that file by its absolute path. The path goes in the list of file path patterns that are refused write access, which is empty (`[]`) by default. That list is `denyWrite`, a `string[]` field of `SandboxFilesystemConfig`, set under `filesystem` in the `sandbox` option of `query()`. In the example, the session's working directory is `/srv/app`.

```typescript
options: {
  sandbox: {
    enabled: true,
    filesystem: { denyWrite: ["/srv/app/config.json"] }
  }
}
```